Reliable knowledge cutoff and training data cutoff are two separate dates given for each Claude model. The first marks how far the model's knowledge is most extensive and reliable. The second describes the broader range of data that was used. Anthropic's Transparency Hub, at https://www.anthropic.com/transparency, has details on both.